The `@beta_tool` decorator, imported from `anthropic` in the Python SDK, reads a function's arguments and docstring and derives the tool's JSON schema from them. Nobody writes that schema manually. A typical tool for the beta tool runner, which executes tools when Claude calls them, has type hints, a one-line summary, and an `Args:` section covering every parameter.

```python
import json
from anthropic import Anthropic, beta_tool

@beta_tool
def get_weather(location: str, unit: str = "fahrenheit") -> str:
    """Get the current weather in a given location.

    Args:
        location: The city and state, e.g. San Francisco, CA
        unit: Temperature unit, either 'celsius' or 'fahrenheit'
    """
    return json.dumps({"temperature": "20°C", "condition": "Sunny"})
```